**Q: Our log collector has always sent `order=asc` to the Claude for Government Compliance API, and it never made a difference. Can I assume the parameter is still ignored?**

No, that stopped being true in Claude for Government release 2026.11.19.1, which listed it as a breaking change. The Compliance API had ignored the `order` parameter until then, and that release made it honor the value. With `order=asc`, events come oldest first, and the `after_id` parameter pages toward newer events. Only `asc` and `desc` are accepted, and any other value returns a `400`. Check what your collector sends: a misspelled value that used to be ignored now fails, and a request with `order=asc` now gets the oldest events first.